**What's the setting called that lets the Claude SDK thread helper fall back to ordinary, thread-free requests? We have Ruby, Java and C# services, and the spelling trips me up.**

It's the unsupported-request behavior, which you set when creating the message thread helper (beta). With the "continue unthreaded" value, the helper carries on without `thread` after a `thread_unsupported_request` error.

| SDK | Option | Value |
| --- | --- | --- |
| Python | `unsupported_request_behavior` | `continue_unthreaded` |
| Ruby | `unsupported_request_behavior` | `:continue_unthreaded` |
| Java | `unsupportedRequestBehavior` | `CONTINUE_UNTHREADED` |
| TypeScript, PHP | `unsupportedRequestBehavior` | `continue_unthreaded` |
| C# | `UnsupportedRequestBehavior` | `ContinueUnthreaded` |
| Go | `UnsupportedRequestBehavior` | `BetaMessageThreadUnsupportedRequestBehaviorContinueUnthreaded` |

Without this value, the error reaches your code. A tool runner that creates its own thread already uses it by default.